Seven points, from 74% to 81% against a human master's judgment, is how much one JSON file raised Benjamin Torralbo's eval, with no change to the system prompt. The same file is what lets his app diagnose "rising damp on alerce wood siding" instead of generic "wood damage." Drawn from hours of interviews with his carpenter father, it carries diagnostic rules (17), native Chilote woods (7), local trade dialect terms (16), benchmark prices (19) and common mistakes of the craft (9). It is injected into every diagnosis made by MaestrIA, his entry in the Built with Opus 4.7 Claude Code hackathon.